Volunteers at a genealogy society are happy for an agent to search and correct transcribed parish records with little supervision. Their webmaster draws the line at terminal commands on those folders: he wants to see each one before it executes.

In Claude Managed Agents this takes a single override on `agent_toolset_20260401`. The `default_config` keeps every built-in tool enabled under `auto`, where the server evaluates each call. An entry in `configs` replaces that policy for `bash` alone:

```json
{
  "type": "agent_toolset_20260401",
  "default_config": { "enabled": true, "permission_policy": { "type": "auto" } },
  "configs": [
    { "name": "bash", "permission_policy": { "type": "always_ask" } },
    { "name": "web_fetch", "enabled": false },
    { "name": "web_search", "enabled": false }
  ]
}
```

Every shell call now pauses until he sends a `user.tool_confirmation`. Tools such as `edit` and `grep` stay on `auto`, which may still deny or pause an individual call.